The `scope` parameter of the `WWW-Authenticate` header tells an MCP client which scopes, meaning which permissions, it needs for accessing a resource. Under Model Context Protocol (MCP) authorization for HTTP-based transports, version 2026-07-28, an MCP server SHOULD include it, in the form defined by RFC 6750 Section 3. The client then knows right away what to request during authorization. This follows the principle of least privilege and keeps clients from asking for excessive permissions.